**My plan for varied UI designs was to raise `temperature` and rerun. What do people do on Claude Sonnet 5?**

That plan won't run, since Claude Sonnet 5 doesn't accept `temperature` and returns a 400 error if you set it. The recommended route to meaningfully different design directions across runs is to have the model pitch options first and build afterward:

```text
Before building, propose 4 distinct visual directions tailored to this brief (each as: bg hex / accent hex / typeface, plus a one-line rationale). Ask the user to pick one, then implement only that direction.
```

This step breaks Claude Sonnet 5 out of its default visual style. It also hands control to your users, who choose the direction before implementation starts.